**How do I undo a channel override in Claude Tag?**

*Q: I dropped `instructions` from my update payload, expecting the channel to go back to the defaults. The old text is still there. Why?*

A: A setting that you omit keeps its value in the Claude Tag API (beta, Claude Enterprise organizations only). To make a Slack channel or workspace inherit a setting again, set it to `null` explicitly, which is `None` in Python:

```python
import anthropic

client = anthropic.Anthropic()

channel = client.beta.organization.claude_tag.slack_channels.update(
    "slch_011CZkZmRt4vNq8sHbYw2KdX",
    settings={"instructions": None},
)

print(channel.settings.instructions)
```

The first argument is the channel's `slch_` API ID. After this request, the response contains no instructions, and only the inherited ones apply in that channel.